Yuki is building the checkout screens of a mobile app and has a demo on Thursday. The backend team will not finish the endpoints for another three weeks, so her screens have nothing to call.

The Postman plugin for Claude includes api-mocking for this gap. A mock stands in for an API that cannot be called yet, and api-mocking is meant for when a frontend, client or demo needs an API that isn't built or reachable yet. Yuki's app and her demo both match. It also fits the backend team's side of the problem, because it is for cases where other teams should build against an API before it ships. A direct request works as well: api-mocking applies when the agent is asked to mock an API.